To choose among many tested Claude API agent settings, a product can commit to an accuracy floor and one latency metric first, then filter, sort and take the top entry. The Python below keeps settings at or above the floor, orders them by the metric ("p50", "p90", "first token p50" or "first token p90") and flags statistical ties with the fastest. `RACE` holds the sweep results and `SETTINGS` lists the configurations. The floor (0.95) and the metric live in `bounds`, an instance of the frozen `Bounds` dataclass from the Claude latency optimization cookbook published November 2, 2026.

```python
PRODUCTS = {name: Bounds(bar=0.95, metric=metric) for name, metric in MEASURES.items()}

bounds = PRODUCTS[name]
inside = [cfg for cfg in SETTINGS if not bounds.outside(cfg)]
inside.sort(key=lambda cfg: RACE.value(cfg, bounds.metric))
pick = inside[0]
for cfg in inside[:shown]:
    tied = cfg != pick and RACE.versus(cfg, pick, bounds.metric).verdict == "not significant"
```